Because Claude's memory tool (`memory_20250818`) has a client-side implementation, an application needs its own object to handle the memory operations that Claude asks for. The Python notebook on memory and context management in the Claude Cookbook takes its helper functions from `memory_demo.demo_helpers` and sets up that object with the base path `./demo_memory`. The class it instantiates is `MemoryToolHandler`, imported from the `memory_tool` module:

```python
from memory_tool import MemoryToolHandler

memory = MemoryToolHandler(base_path="./demo_memory")
```